Some API providers do not support server-side fallbacks. For those providers, the Anthropic C# SDK's Foundry package gained a way to perform fallbacks on the client instead of the server. This arrived on 2026-06-09, when version 0.7.0 of `Anthropic.Foundry` added what it called the client-side fallbacks middleware.